Salesforce, Palo Alto Networks, Cox Automotive, Novo Nordisk and IG Group are cited by Anthropic as enterprises already using Claude to transform their operations. They serve as examples for organizations that are considering starting an AI transformation of their own. All five are named in the chapter "Your AI transformation starts today" of Anthropic's Enterprise AI Transformation Guide.